**Looking up subnets in two Availability Zones**

To see each subnet's ID, Availability Zone, and CIDR block in one table, start from a VPC ID, which `aws ec2 describe-vpcs` can supply, and filter on it:

```bash
aws ec2 describe-subnets --filters "Name=vpc-id,Values=<your-vpc-id>" \
  --query 'Subnets[].{ID:SubnetId,AZ:AvailabilityZone,CIDR:CidrBlock}' --output table
```

The AWS example deployment of Claude apps gateway for Claude Code needs two private subnets whose `AZ` values differ, because its internal load balancer spans two zones. Their IDs become `PRIVATE_SUBNETS`, and the VPC's ID becomes `VPC_ID`.